**I handle the tech side for our agency and like to know what a plugin exposes before agents install it. Which tools does MGT Quoting give Claude?**

The MGT Quoting plugin, listed in the Claude marketplace for licensed agents quoting MGT small-business commercial insurance, provides eight tools:

- `appetite_check`
- `create_quote`
- `edit_quote`
- `get_product_create_schema`
- `get_quote_schema_catalog`
- `get_quoting_plan`
- `resolve_business_classification`
- `validate_quote`

The listing describes the plugin's work as checking appetite, classifying the business, and creating, editing, and validating quotes. It also states that Claude doesn't bind coverage or take payment through MGT Quoting.